**Cheat Sheet: Where Each Setting Lives in an Anthropic Terraform Configuration**

The Anthropic Terraform provider (beta) nests several settings inside objects. This sheet locates the ones used in a first Claude Managed Agents configuration.

**Provider source.** Inside `required_providers`, write `anthropic = { source = "anthropics/anthropic" }`. No other address is official. The spelling matters because a provider runs with access to your Anthropic credentials, and one from elsewhere could read them.

**Networking.** It belongs to `anthropic_beta_environment`, the isolated cloud container that runs an agent's tools, at `config.cloud.networking`. The value `limited = { allow_package_managers = true }` restricts the container to package registries and code hosts.

**Model, prompt and tools.** These belong to `anthropic_beta_agent`:

```hcl
resource "anthropic_beta_agent" "assistant" {
  name        = "quickstart-assistant"
  description = "General-purpose assistant with the built-in toolset."

  model = {
    id = "claude-opus-5-6"
  }

  system = "You are a concise, careful assistant."

  tools = [
    {
      agent_toolset_20260401 = {
        configs = [
          { web_search = { enabled = false } },
          { web_fetch = { enabled = false } },
        ]
      }
    },
  ]
}
```

- `model` takes an object, and the model name goes in its `id` field.
- `system` holds the system prompt.
- `tools` is a list, and `agent_toolset_20260401` in it is the built-in toolset.
- `configs` takes one object for each tool you configure, keyed by the tool's name.

**How the two resources interact.** Limited networking on the environment also governs web search and web fetch. When `allowed_hosts` is absent, those tools produce neither search results nor pages, which is why the agent above disables both.